A response that finishes normally is labeled with a new value once Text Completions code is ported to the Messages API, as the `anthropic` Python SDK 1.x requires. That value is `"end_turn"`, so ported code that checks for an ordinary finish should look for it. The older values `"max_tokens"` and `"stop_sequence"` still appear with the same spelling. All three are values of `stop_reason`.